Formation, banking, capital calls, distributions, taxes and reporting are the fund operations listed to support one company's claim that no other platform runs more of a fund's operations. The company is AngelList, and the claim is its own, made in its Claude marketplace listing. There it addresses fund managers and describes itself as "the system of record your fund already runs on." The product it says opens all of those operations to queries, wherever the user works, is AngelList MCP.